**Installing the Claude CLI with tools you already have**

Developers can install `ant`, the Claude API's CLI, through a toolchain already on their machine. Anyone who wants a build from source should first check the Go version, since 1.26.11 is the minimum, and then run:

```bash
go install github.com/anthropics/anthropic-cli/v2/cmd/ant@latest
```

Someone working on a Mac can instead install it from Anthropic's Homebrew tap:

```bash
brew install anthropics/tap/ant
```